Making a commit, going from commit to pull request in one step, and clearing out local branches whose remote counterparts were deleted are three separate git jobs. Each has its own slash command in one Claude marketplace plugin: `/commit`, `/commit-push-pr` and `/clean_gone`, respectively. These three commands make up the interface of the plugin called Commit Commands.